**Do my recorded request and response fixtures need redoing for PHP v1?**

*We snapshot the JSON bodies that the Claude API PHP SDK sends, and we assert on parsed responses. With v1 handling enums differently, I assume all of that is stale.*

The enum change by itself gives you no reason to redo them. v1 stores the value of an enum case that you pass to `with()` or a setter, where earlier versions stored the case. The JSON sent to the Claude API is the same either way, and objects that the SDK builds from a response are unaffected by this change.

Look instead for code that sets a property with a case, reads it back, and compares it with that case. That comparison is now false and throws nothing. Compare with the value, as in `AllowedCaller::DIRECT->value`.